An IT administrator at a school prepares Windows machines for a programming class, and two of them refuse to cooperate with Claude Code.

The first prints `Claude Code on Windows requires either Git for Windows (for bash) or PowerShell`. Claude Code on Windows needs a shell, and it accepts one of two: Git for Windows, which supplies bash, or PowerShell. Installing a shell clears the error, and either option satisfies the requirement.

The second machine prints `Claude Code does not support 32-bit Windows`. The administrator notices that she launched the PowerShell entry labelled x86. The fix for this message is to open Windows PowerShell, not the x86 entry. She closes that window, starts the regular Windows PowerShell entry and tries again there.